The MyChatBot connector for Claude puts a business's AI sales agent on customer channels in two ways. For the business's own website, it adds a chat widget with the tool `create_website_widget`. For messaging apps, each channel is connected with one link, and there is a tool for each: `get_channel_setup_link_telegram` for Telegram, `get_channel_setup_link_whatsapp` for WhatsApp and `get_channel_setup_link_instagram` for Instagram.